Deleting and redeploying repairs one cause of the message "Anthropic could not assume the verify role" in Enterprise Frontier Safeguards (beta) storage on Amazon S3. It applies when the successful CloudFormation stack was created at your first deploy for this bucket. Remove that stack; its bucket and KMS key survive, so also remove the unused bucket, plus any failed stack named as in the Claude Console **Connect storage** dialog's command. Redeploy using that dialog's own command and file. The cause this fixes is an edited `RoleDigest` value in the deploy command.